**A teammate set up the Claude Code GitHub Action with `/install-github-app` a while back. What do I delete to make it stop running?**

Remove the workflow files. Look in `.github/workflows/` and delete every workflow that uses `anthropics/claude-code-action`; once those are gone, the Claude Code GitHub Action no longer runs. Since your teammate used quick setup, the file to look for is `claude.yml`. If they selected the pull request review workflow during setup, there is also a `claude-code-review.yml` to delete. The authentication secret and the Claude GitHub App are separate pieces of the setup, and a full uninstall deals with each of them in its own step.